**Quick one: Python loop to print what a Claude Managed Agents session has, then save the first file to disk?**

List with the session ID as `scope_id`, iterate over the result, and download by file ID:

```python
files = client.beta.files.list(
    scope_id="sesn_abc123",
    betas=["managed-agents-2026-04-01"],
)
for file in files:
    print(file.id, file.filename)

content = client.files.download(files.data[0].id)
content.write_to_file("output.txt")
```

The `betas` argument is there because filtering by `scope_id` requires the Claude Managed Agents beta header. `files.data[0].id` picks the first entry, and `write_to_file` stores its content locally as `output.txt`. Outputs sometimes take a few seconds to be listed after the session goes idle, so list again after a short delay if the file you expect is missing.